# Troubleshooting: a Bundle credential will not delete (HTTP 400 or 403)

**Symptom.** A request to the beta Delete Bundle Credential endpoint of the Claude API's organization Claude Tag API, `DELETE /v1/organizations/claude_tag/bundles/{bundle_id}/credentials/{credential_id}`, fails with status 400 or 403.

**First check.** Several causes share each status, so open the response body and read `error.details.error_code`. That field identifies the errors specific to this endpoint. The endpoint can also return the Claude API's general HTTP errors, so a failure may be one of those instead.

**If the status is 400,** the endpoint-specific code is one of three:

- `bundle_attachment_not_supported`
- `bundle_on_call`
- `credential_read_only`

The code `credential_read_only` means that the credential is read-only. A credential of that kind is changed in claude.ai.

**If the status is 403,** five endpoint-specific codes are possible:

- `api_key_scope_missing`
- `claude_tag_credentials_not_enabled`
- `claude_tag_writes_not_enabled`
- `compliance_configuration_restricted`
- `organization_level_scoped_api_key_required`

The code `claude_tag_credentials_not_enabled` reports that Bundle Credentials are not enabled for the organization. The credential can still be removed in that case, because an organization owner can delete it in claude.ai.

Two of the 403 codes are easy to confuse in a log. Both `claude_tag_credentials_not_enabled` and `claude_tag_writes_not_enabled` begin with `claude_tag_` and end with `_not_enabled`, so compare the whole string before asking an organization owner to act.